**Piping notes into a session on Windows**

Marta, a technical writer on Windows, wants to open Claude Code with her notes already loaded, so she runs `type notes.md | claude`. No interface appears. A message beginning `Claude Code can't read the keyboard here: stdin is not a terminal` is printed and she is back at the prompt.

Without `-p`, `claude` starts an interactive session, which needs a terminal for keystrokes, and her pipe replaced stdin. On Windows, Claude Code can't fall back to the console for input yet, so it prints the message to stderr and exits with code 1 instead of starting the interface. Versions before v2.1.287 didn't print this message.

For an interactive session, Marta runs `claude` directly in Windows Terminal, PowerShell, or Command Prompt, without piping or redirecting its input. To send the notes as a prompt and print the reply, she adds `-p`.